A system installation of Qt5 can clash with the Qt5 libraries that ship with the Zoom Video SDK for Linux. Clearing the conflict means taking system Qt5 off the path, making sure the SDK's copies are located before any others, and configuring the RPATH library search path properly in CMake. The message that signals this conflict, according to the Qt5 troubleshooting guide in the partner-built Zoom plugin of the knowledge-work-plugins repository, is "version `Qt_5.15' not found".